**Q: Is Resumable Messages the thing blocking my message threads? I'm on the Google-managed version of Claude on Google Cloud and I'm about to strip out the beta header to test.**

You can skip that test, because the result will be the same. Claude Models on Google Cloud (Google managed) doesn't offer message threads at all. They're unavailable in a request that enables Resumable Messages, and they're equally unavailable in a request that doesn't. The two features aren't in conflict here; the limit belongs to the platform. If you want turns that can stop early and be continued with a resumption token, keep sending `resumption-2026-10-08`, since Resumable Messages is supported there in beta, and build the conversation without threads.